**Auditing four call paths in a Go service**

A survey-analysis company writes its backend in Go and wants the Claude SDK to continue paused answers everywhere. The service has four unusual paths: it counts tokens before sending, submits bulk jobs, sets the thread field itself on some requests, and wraps one client in backup-model middleware.

The SDK's automatic resuming for Resumable Messages (beta, header `resumption-2026-10-08`) covers none of the four:

- It doesn't apply to token counting.
- It doesn't apply to the Message Batches API; a paused batch request can be resumed in a later batch.
- It doesn't apply when `Thread` (the C# and Go name for `thread`) is set without the thread helper.
- It doesn't work with the fallback middleware.

Moving the threaded requests onto the thread helper lets the SDK resume them. For fallback, server-side fallback is the option where it is available.